**Q: Our team is careful, but I worry that someone will slip and commit a Claude API key one day. Is there a practice for catching that, beyond telling people to pay attention?**

Yes, it is called secret scanning: checking your source control repositories for secrets that were committed by accident. Anthropic's advice is to do it regularly and to make it part of your development workflow, not a one-time cleanup.

Built into the workflow that way, scanning helps you catch and prevent accidental exposure of Claude API keys in your code repositories. The same checks also cover other sensitive information that may have ended up in the code.